# Readiness checklist before inviting a real customer to link

Work through these items for an app that uses Linked billing, the Claude Platform OAuth beta that charges Claude API requests to a customer's organization. As prerelease software, it might not be suitable for production use.

- [ ] **The app has an operator service account and a default workspace that isn't archived.** A gap in any of these is the usual reason that the code exchange, which turns an approval code into a connection, answers `unauthorized_client`.
- [ ] **The exchange response is saved right away.** The customer's OAuth tokens are issued a single time.
- [ ] **Tokens are kept as secrets, even if unused today.** Requests sent as your service account don't need them, but giving each customer a separate credential does.
- [ ] **The team knows what a lost refresh token costs.** Getting another requires unlinking the customer, who then links again.
- [ ] **Each request has a chosen payer.** You pick the customer or yourself per request, unless Anthropic has limited your organization to billing customers. In that case the customer must be billed.
- [ ] **Test spend is budgeted.** The test customer, your own second organization, is charged actual money.
- [ ] **A customer-paid call succeeds from Python.** Substitute your test customer's profile ID:

```python
client = anthropic.Anthropic()

message = client.beta.messages.create(
    model="claude-opus-5-6",
    max_tokens=1024,
    messages=[{"role": "user", "content": "Hello, Claude"}],
    betas=["user-profiles-billing-2026-10-01"],
    user_profile_id="uprof_01HV9Z",
    billing_policy={"type": "billing_policy", "bill_to": "user_profile"},
)
```

- [ ] **Profile IDs are verified on every request.** An ID that belongs to another linked customer bills that customer without an error.